**Where connector suppression does and doesn't follow the usual rules**

Connectors in the Claude desktop app's local and SSH sessions keep arriving no matter what managed MCP file sits on the machine, because the app delivers them itself. Claude Code cloud sessions go the other way: their connectors are suppressed, and turning on `allowAllClaudeAiMcps` (which restores only connectors Claude Code fetches itself) changes nothing. That happens when the session's host, for example a self-hosted runner host, has a `managed-mcp.json` deployed.